The `results()` method under `client.messages.batches` in the Anthropic TypeScript SDK gives access to the output of a Message Batch, an array of Messages API requests submitted together. It takes the batch's `id` and is used once the batch's `.processing_status === 'ended'`. Entries are read with `for await`, and `entry.result.message.content` is read after confirming that `entry.result.type` equals `"succeeded"`.

```typescript
// batch was returned by client.messages.batches.create()
const results = await client.messages.batches.results(batch.id);
for await (const entry of results) {
  if (entry.result.type === "succeeded") {
    console.log(entry.result.message.content);
  }
}
```